# An seo-ai-visibility Audit from Start to Finish

This sequence follows the audit checklist in the seo-ai-visibility skill of Anthropic's Small Business plugin, found in the GitHub repository anthropics/knowledge-work-plugins.

**Stage 1: Fetch.** Any public website can be audited with no connector, by retrieving pages, reading their HTML and noting what is present. The targets are the homepage, each service or category page, location pages, contact and about pages, recent blog or resource items, `/robots.txt` for crawler rules including AI crawlers, `/sitemap.xml` for whether pages are discoverable at all, and `/llms.txt`. Location pages matter because local search relies on them existing and being distinct.

**Stage 2: Check the site.** Technical, on-page and content checks are applied to what was fetched.

**Stage 3: Look beyond the site.** The Google Business Profile should be claimed and complete, with correct hours and categories. Trade-specific industry directories are checked because assistants and search both read them. On review platforms, presence and recency count, not just star count. Local citations must match the site's name, address and phone exactly. According to the checklist, mismatched details across listings are among the most common reasons that search and assistants describe a business wrongly.

**Stage 4: Score and order the fixes.** Findings are rated on impact and effort. For most small sites, the checklist says the usual order is to unblock accidentally disallowed crawlers, fix content that only renders in JavaScript, correct wrong or contradictory facts, add schema.org structured data, publish llms.txt, claim and complete business listings, fix titles and meta descriptions, and lastly rewrite thin or unanswering content.

**Stage 5: Report.** Five findings go in the body and the remainder in an appendix.